**The Discuss phase in `k12-lesson-plan-creation` math lessons**

Discuss is the third phase in the Launch → Explore → Discuss → Synthesize → Exit Ticket sequence used by Anthropic's `k12-lesson-plan-creation` skill for math. The skill's guidance gives it at least 10 minutes. When the request is a short warm-up-style one, Claude is told to shrink the other phases rather than Discuss. The phase must contain at least one named student-to-student talk move (Think-Pair-Share, Turn-and-Talk, partner compare, agree/disagree) and specific discourse prompts rather than generic ones.